Even with programmatic setup, one item has to be fetched from the Claude Console: the setup file. A Claude Platform customer who prefers not to connect the bucket, key, and roles in the Console can instead register, activate, and attach the bucket by API. For customer-owned storage in the Enterprise Frontier Safeguards (EFS) beta, the interface that performs those three steps is the Admin API.